**Fullscreen mode in attached sessions**

Fullscreen mode is how Claude Code always renders a background session you have attached to, whatever your `tui` setting says. The reason is that a background session has no terminal scrollback to append to. Use `PgUp`, `PgDn` or the mouse wheel to scroll, and `Ctrl+O` for transcript mode. Your terminal's native scroll and tmux copy mode show only the current viewport, as with any fullscreen application. Attaching happens from agent view (`claude agents`, research preview) or with `claude attach <id>`.